While sketching a birdwatching app's backend, a Rust developer adds a to-do item: write a small wrapper that stamps the right opt-in header on every request to the hosted Claude agent. The feature is still in beta, so she assumes the header is her job, and she starts hunting for its value.

The to-do item can be deleted. In the Rust SDK, the Claude Managed Agents methods sit under `client.beta()`, and each of them adds its beta header itself. A call needs only its parameters:

```rust
use anthropic::types::beta::environments::EnvironmentCreateParams;

// config is a BetaCloudConfigParams value built earlier
let params = EnvironmentCreateParams::new("my-dev-env").config(config);
let environment_id = client.beta().environments().create(params).await?.id;
```

No header appears in that code, and none is missing. The same holds for `client.beta().agents()`, `client.beta().sessions()` and `client.beta().vaults()`.